Rotating the encryption key material behind a Claude API Workspace is done on the organization's own cloud KMS, by rotating the underlying key there. The Workspace keeps referring to the same customer-managed encryption key (CMEK) configuration afterward. That reference is the `external_key_id` field of Update Workspace, which can't be replaced after a key is attached and keeps its value through the rotation.